**Q: Is there a separate renew or heartbeat method for MCP event webhooks? What if I never renew?**

Renewal reuses the subscribe method. In the GitHub example of SEP-3415 (MCP Events extension, created 2026-10-05), the keepalive is another call to `events/subscribe` with the same key. The server refreshes the subscription's TTL, its time to live, and responds with a new `refreshBefore`, together with `cursor` and `deliveryStatus`. That example stores subscriptions in Redis for illustration, so the refresh is an `EXPIRE` on the subscription's key. If no refresh arrives, the stored key expires and the subscription is gone. The proposal's non-normative guidance has the client SDK make these calls in the background before `refreshBefore`.